The Anthropic SDK for Ruby requires Ruby 3.2.0 or later. The SDK, published as the `anthropic` gem, lets Ruby applications reach the Claude API, so an application that plans to add the gem to its Gemfile needs to be running version 3.2.0 of the language at a minimum. Releases of Ruby older than 3.2.0 do not meet the requirement.